# Field notes: a customer-service bot on Claude Mythos 5

These notes follow one bot built on the Claude API with prompt caching and thinking enabled, and record which mid-conversation changes kept its cached prefix.

**Customers interrupting.** After an order lookup, customers often type a follow-up, which is a regular user message and not a tool result. Claude Mythos 5 preserves previous-turn thinking blocks by default, so the messages cache stayed valid. Mythos 5.1, Mythos 5.2, Mythos Preview, and Claude Fable 5, 5.1 and 5.2 share that default.

**A refund tool that appears partway through.** Editing the top-level tool definitions would have invalidated all three cache tiers. The bot used a `tool_addition` block in a system message inside `messages`, and a `tool_removal` block later. These need one of two beta headers, `inline-tools-2026-09-15` or `mid-conversation-tool-changes-2026-07-01`. Beyond Mythos 5, 5.1 and 5.2, they work on Fable 5, 5.1 and 5.2, Opus 4.8, 5, 5.5 and 5.6, Sonnet 5.5 and 5.6, and Haiku 5.5. Claude Sonnet 5 does not support them.

**Tone reminders each turn.** The team had not enabled the `mid-conversation-system-clear-at-2026-08-21` beta. It appended each reminder as a text block following the `tool_result` blocks and never deleted old ones, which left the prefix unchanged.

**More effort for hard cases.** This was the gap. The cache-preserving effort message, behind the `mid-conversation-output-config-2026-07-01` beta header, does not list Claude Mythos 5, even though that model takes mid-conversation system messages and tool blocks. Claude Fable 5 and Claude Opus 4.8 are in the same position. The team kept one effort setting for the whole route.